How much access should each assistant get? An aquarium supply store's developer was about to hand one set of internal endpoints, including order submission, to both a customer helper and a staff helper.

The Claude for commerce blueprint, an open-source reference for commerce agents on Claude, gives each agent a backend interface of its own. For the shopping agent, the developer implements a single interface over six kinds of service: catalog, cart, preferences, order, policy, and fulfillment. That interface has no method that places an order and none that moves money, so order submission stays out of it.

The merchant agent, which supports the people running the store, connects through a different interface. It reaches analytics, catalog, inventory, pricing, and campaign systems. The developer therefore writes two implementations, one per agent, each over its own list of services.